"Monitor the limit" is an ongoing watch over a non-promptable Claude offering, meaning an offering whose product restricts what end customers can send, see, or both. The builder looks out for replies that go beyond the limit. The guardrail also says how to handle people who try again and again to get around the limit: throttle them or block them.